The skill ID `xlsx` selects Claude's Excel Skill, which generates Excel workbooks. In the Claude Cookbook notebook "Claude Skills for financial applications" (October 15, 2025), written in Python for `claude-sonnet-5-5`, the ID appears in a one-item skill list passed to the notebook's own `create_skills_message` helper along with the prompt. The helper places that list in `container={"skills": skills}` of a beta Messages request, and `prefix` sets the prefix for the downloaded files.

```python
excel_response, excel_results = create_skills_message(
    client,
    financial_dashboard_prompt,
    [{"type": "anthropic", "skill_id": "xlsx", "version": "latest"}],
    prefix="financial_dashboard_",
)
```